**Tool use block IDs (Claude API)**

Each tool use block, the block in which Claude requests a tool call, gets a unique ID. When Claude requests several calls in one response, the developer must match these IDs when sending back results, using the `tool_use_id` field of each tool result block. The IDs let Claude pair every result with its request even if the results arrive in a different order. For example, Claude may send ab3 for 10 + 10 and po9 for 30 + 30, and the server may reply with po9 (output 60) before ab3 (output 20).